**How do I get an `org:admin` token that isn't tied to any workspace?**

*Need one for Anthropic's organization webhooks endpoints. Using the `ant` CLI.*

Log in under a new profile, request `org:admin` as the only scope, and pass the base URL explicitly. Here `admin` must be a profile name that you haven't used yet:

```bash
ant auth login --profile admin --scope "org:admin" --base-url https://api.anthropic.com
unset ANTHROPIC_BASE_URL ANTHROPIC_API_KEY
export ANTHROPIC_AUTH_TOKEN=$(ant auth print-credentials --profile admin --access-token)
```

The resulting OAuth token is bound to no workspace, so the Admin API's `/v1/organizations/webhooks` endpoints accept it. Unsetting `ANTHROPIC_BASE_URL` keeps a proxy or gateway named there from receiving the admin token. Unsetting `ANTHROPIC_API_KEY` stops the SDK and CLI from using the key in place of the token.